Claude for Financial Services Skills produce deliverables such as Excel models, company profiles and research reports, and the first output does not have to be the last. Under the "review and refine" best practice, the user looks over what Claude generated with a Skill and then asks for adjustments or additional analysis. After a comps analysis, for instance, the user might ask Claude to swap out a peer or revise a figure that doesn't tie out. The Skills are a research preview feature for Claude for Financial Services users, with access granted from a waitlist.